**Protecting credentials in Claude Code 2.1.257**

Credentials placed in an MCP server's URL or request headers were masked out of logs as of September 1, 2026, when Claude Code 2.1.257 added redaction to the debug and error logs for MCP connections and OAuth. That version also extended pinned TLS certificate verification, previously done for the managed settings fetch, to two more request types: signing in to a Claude apps gateway and refreshing its token.